A pair of developers at a sailing school, one on Linux and one on Windows, want the same folder layout while they test Claude against a private boat-booking server. They have been pasting the hostname into each command by hand.

The quickstart for MCP tunnels on Claude Platform (research preview) uses a `mcp-tunnel` directory with `config` and `data` subdirectories, plus two variables holding the **Domain** and **Token** copied from the Claude Console. Later commands read those variables.

On macOS or Linux:

```bash
mkdir -p mcp-tunnel/{config,data}
cd mcp-tunnel
export TUNNEL_DOMAIN=YOUR_TUNNEL_DOMAIN_HERE
export TUNNEL_TOKEN='eyJ...'
```

In Windows PowerShell:

```powershell
New-Item -ItemType Directory -Force -Path mcp-tunnel/config, mcp-tunnel/data | Out-Null
Set-Location mcp-tunnel
$env:TUNNEL_DOMAIN = "YOUR_TUNNEL_DOMAIN_HERE"
$env:TUNNEL_TOKEN  = "eyJ..."
```

The variable names match on both systems. Bash sets them with `export`, and PowerShell uses the `$env:` prefix.